**Deleting a member's spend limit in Claude Enterprise: do they become unlimited?**

*We're on Claude Enterprise. I gave one engineer a custom spend limit, and I'm nervous that deleting it through the API wipes out every cap on them. Also, can I clear a group's limit the same way?*

Deleting it doesn't wipe out the other caps. For a Claude Enterprise organization, the Claude API's beta Delete Spend Limit endpoint, `DELETE /v1/organizations/spend_limits/{spend_limit_id}`, removes a per-user override, meaning a limit set for one particular member. Afterward your engineer falls back to any spend limit they inherit at that period.

The group's limit is a different matter: this endpoint can't delete it. Seat-tier, group and organization-level spend limit rows in a Claude Enterprise organization are all outside what it can remove.